**Q: Do the Zoom Team Chat contact endpoints all use scopes starting with `team_chat`?**

Two of the three do. According to the granular OAuth scope reference in the Zoom plugin of Anthropic's knowledge-work-plugins repository, getting a user's contact details uses `team_chat:read:contact`, and listing a user's contacts uses `team_chat:read:list_contacts`. Neither lists an `:admin` variant.

Searching company contacts is the exception. Its scope begins with `contact`, and it comes in two forms:

```
contact:read:list_contacts
contact:read:list_contacts:admin
```

The strings `team_chat:read:list_contacts` and `contact:read:list_contacts` differ only in their prefix. The first belongs to listing a user's contacts, and the second belongs to company contact search.